Freelancer Mateo has two sets of reusable instructions for agents he builds with the Claude Agent SDK. One describes a particular client's release steps and makes sense in that repository alone. The other is his own way of writing commit messages, which he has been copying into every project.

Both can be Agent Skills, meaning directories that contain a `SKILL.md` file. Where he saves each one sets its reach. The two most common discovery levels are:

- **Project skills** in `.claude/skills/`, available only in the current project. The release steps go here.
- **Personal skills** in `~/.claude/skills/`, available across all his projects. The commit style goes here, once.

Default `query()` options load both. If Mateo sets `settingSources` (TypeScript) or `setting_sources` (Python) himself, he must include `'project'` and `'user'` to keep them.